Claude Agent SDK proved the easiest agent framework to build on when Freedom Forever, a residential solar installer, evaluated options for automating permit work, according to Anthropic's case study. Developing and running the company's web automation benchmark took about three weeks. Freedom Forever launched its first production agents two weeks after that. Ease of development counted alongside the SDK's performance on the benchmark.